**Content capture and `otlpEndpoint`**

Content capture is the part of the OpenTelemetry export in Claude Desktop on third-party (3P) that exports content to an organization's own collector. The captured content has one destination: the `otlpEndpoint` that the organization has configured. Anthropic does not receive it. That statement covers the export only. Conversations still go to the inference endpoint, where data handling depends on the provider; on the Claude API, for example, conversations are sent to Anthropic.